**Can the app's owner stand in as its own customer?**

For an organization that Anthropic has limited to billing customers, so that all its Claude API model requests must bill a linked user profile, the answer depends on the OAuth app's status. Picture a user profile (a customer record in Linked billing, which is in beta) whose link points back to the organization that owns the app. Requests billed to it are refused with `linked_billing_required` under every status but one. The status that permits them is **Testing**.